The `auto` type of `tool_choice` is the first of four steps that stand in for forced tool use, which Claude Sonnet 5.6 rejects with a 400 error:

1. Send `tool_choice: {"type": "auto"}`, and add code for responses that contain no tool call.
2. State in the prompt when the tool should be used.
3. Add `strict: true` to the tool and `additionalProperties: false` to every object in its schema. Strict tool use accepts only a subset of JSON Schema.
4. Update that tool's schema keywords and the code that handles its responses.